**Subagent output scanning in Claude Code**

Subagent output scanning is a check Claude Code runs on each subagent's final report before Claude reads it. It exists because a subagent, working in its own context window, may have read files, web pages, or command output you never reviewed, and such text can contain instructions aimed at the main conversation. The scan makes two kinds of change: inserting backslashes and prepending a marker line. It never removes or rewords any part of the report.